**Q: Where do the rules cited by the anthropics/healthcare fraud-detection skill come from, and are they downloaded every time?**

The detectors cite against `data-cache/reference/<quarter>/reference.duckdb` under `$CLAUDE_HEALTHCARE_DATA/fraud-detection`. It is seeded only on the first run or for a new quarter, and skipped if already present. Seeding fetches about 34 sources:

```bash
node "${CLAUDE_PLUGIN_ROOT}/skills/fraud-detection/scripts/fetch-reference.js" 2026q3
node "${CLAUDE_PLUGIN_ROOT}/skills/fraud-detection/scripts/fetch-enrichment.js"
```

Policy PDFs, such as the NCCI manual and MLN articles, land as text under `reference/<q>/policy/*.txt` so they can be searched with grep. Everything keyed goes into `reference.duckdb`. When a fetch fails or a table is missing, the skill's `REFERENCE-DATA.md` has the source URLs and recovery steps.